Before wiring Claude into a mental-math trainer, a developer wants one smoke test: a multiplication, worked carefully, with the reasoning readable in the output. With the Claude API's TypeScript SDK and Claude Opus 5.6, the whole call is:

```typescript
const response = await client.messages.create({
  model: "claude-opus-5-6",
  max_tokens: 16000,
  thinking: { type: "adaptive", display: "summarized" },
  output_config: { effort: "high" },
  messages: [{ role: "user", content: "What is 27 * 453?" }],
});
```

Each of the two settings changes a default. Claude Opus 5.6 always thinks, so `type: "adaptive"` equals omitting the field, but `display: "summarized"` is what makes the thinking text appear; otherwise it is empty. Effort, which controls thinking depth, defaults to `medium` on this model, so `output_config: { effort: "high" }` raises it. A thinking budget has no place in the call, since Claude Opus 5.6 answers one with a 400.